Each autumn a university research lab takes on new students, and Dr. Okafor's lab manager keeps a spreadsheet of who has been asked to join the lab's Anthropic organization. The spreadsheet is often out of date, so a student developer offers to automate both the asking and the tracking.

Organization invites in the Anthropic TypeScript SDK fit this job. `client.organization.invites.create({ ...params })` makes a new invite by sending POST /v1/organizations/invites, and it returns an `OrganizationInvite`. `client.organization.invites.list({ ...params })` fetches the invites with GET /v1/organizations/invites and returns an `OrganizationInvitesPage`, which can take over from the hand-kept spreadsheet. Neither method takes an ID; each accepts a params object alone.

```ts
// OrganizationInvite
const invite = await client.organization.invites.create({ ...params });

// OrganizationInvitesPage
const page = await client.organization.invites.list({ ...listParams });
```